# Service account workspace memberships in the Claude API

A service account in an organization can belong to several workspaces, and it holds a role in each one. The Claude API exposes this relationship through the List Workspaces For Service Account endpoint:

```
GET /v1/organizations/service_accounts/{service_account_id}/workspaces
```

The single path parameter, `service_account_id`, is a string that identifies the service account whose memberships are wanted. The call needs an OAuth access token with the `org:admin` scope, and it does not accept Admin API keys.

A successful response has two top-level fields. The `data` field is an array of `ServiceAccountWorkspaceMember` objects, one per membership. The `next_page` field is an opaque cursor string that fetches the following page, and it is null once no results remain.

The example 200 response shows the shape of an entry:

```json
{
  "data": [
    {
      "created_by_actor_id": "created_by_actor_id",
      "implicit": true,
      "service_account_id": "service_account_id",
      "type": "service_account_workspace_member",
      "workspace_id": "workspace_id",
      "workspace_role": "workspace_admin"
    }
  ],
  "next_page": "next_page"
}
```

Six fields appear in the entry: `created_by_actor_id`, `implicit`, `service_account_id`, `type`, `workspace_id` and `workspace_role`. Every entry reports `workspace_role`, the role that the service account has in that particular workspace, which is `workspace_admin` in this example.

The `implicit` field marks a special case. A service account may lack an explicit membership in the default workspace. In that situation the endpoint still reports a default-workspace membership, flags it with `implicit: true`, and places it first on the first page.